**Claude usage credits never expire, right?**

*I've always treated my usage credit balance as permanent, so I was going to load up a big amount for my Pro account.*

That holds only for older purchases. Usage credits, the prepaid funds that let Pro, Max, and Ultra subscribers keep using Claude past their plan limits, don't expire if they were bought before December 7, 2026. Credits bought on or after December 7, 2026 generally expire 12 months after the purchase date, and whatever is unused then drops out of your balance. The 12-month rule covers one-time purchases, usage bundles, and auto-reload purchases. Some jurisdictions have different expiration dates, which the Consumer Credit Terms address. The purchase flow displays the expiration date before you confirm.